Order matters in Claude Managed Agents: a session cannot be the first thing made, since it needs an existing agent to refer to. A Python flow therefore begins with `agents.create()` (`client.beta.agents.create`) and only afterwards opens a session. The session identifies its agent either by the bare ID, `agent.id`, or by a dictionary giving type, ID and version. Whichever is chosen goes into the `agent` parameter of `client.beta.sessions.create`.

```python
# agent and environment were created earlier
session = client.beta.sessions.create(
    agent={"type": "agent", "id": agent.id, "version": agent.version},
    environment_id=environment.id,
    async_tools={"type": "enabled"},
)
```